**Keeping guests in a Slack channel while still using Claude**

A team that wants to keep its Slack guests and still get answers from `@Claude` needs a claude.ai organization owner. The owner can permit Claude to reply with just the channel's own setup or with full access, using Claude Tag settings → **Advanced** → "Allow Claude to work in channels with guests". One limit remains after that change. Workspace search stays unavailable while any guest is in the channel, and it comes back only if the guests are removed or the conversation moves to a channel that has none.